**A teammate swears there's a setting inside the `compaction` object for protecting the last N messages on the Claude API. I can't find it. Where is it?**

Your teammate is mistaken: no parameter selects the kept turns. In keep-tail compaction, the beta pattern (header `compact-2026-09-04`) that summarizes older turns and retains recent ones verbatim, the selection happens in your own code.

You choose a cut point in the message history. Everything before the cut goes into the compaction request. The message at the cut and everything after it stay out of that request and are kept. In Python, retaining two user-and-reply pairs looks like this:

```python
KEEP_TURNS = 2
split = -2 * KEEP_TURNS
older, recent = history[:split], history[split:]
```

Here `older` is summarized and `recent` is kept. Place the cut so that no tool call is separated from its result.